A consultant setting up admin tooling for an architecture practice approves a partner's ask for more Claude spending room. The response contains two similarly named pieces, both about spending, and she isn't sure what each one represents.

Both are fields of the Claude API's `IncreaseRequestApproveResponse` object, the response type for approving a spend limit increase request:

```
spend_limit: SpendLimit or null
spend_summary: SpendSummary or null
```

`spend_limit` holds a `SpendLimit`, a configured spend limit: a cap on metered spend for one scope and period. `spend_summary` holds a `SpendSummary`, which is the per-member effective-limit report row from `GET /spend_limits/effective`.

To show the configured cap, she reads `spend_limit`. To show the member's row from the effective-limit report, she reads `spend_summary`. Either field can be `null`, so her tool checks each one first.